Last month a co-founder of a pet-sitting app stepped down from admin duties. Now her infrastructure runs act as though the company's CI identity has vanished, although her teammates can still see it.

Nothing was deleted. Through the Anthropic Terraform provider, the Claude API answers "not found" for service accounts, workspace service accounts and federation resources in two cases. One is a federation profile or login that lacks `org:admin`. The other is hers: a login that holds `org:admin` while the person it belongs to is no longer an organization admin.

The symptom depends on the credential type. An API key in the same spot gets a clear refusal rather than "not found". To reach these resources again, the provider block needs a credential with `org:admin` whose user or service account has the admin organization role.